**Computer tool input types and where they live**

`BetaComputerScreenshotInput` is the input type of the `screenshot` method in the beta computer toolset for Claude's computer use tool. `screenshot` is one of four tools with no input fields; the others are `cursor_position`, `left_mouse_down` and `left_mouse_up`. All four still have input types. Those types and every other computer tool input type are imported from one module per SDK: `anthropic.types.beta` in Python and `@anthropic-ai/sdk/resources/beta` in TypeScript.

```python
from anthropic.types.beta import (
    BetaComputerCursorPositionInput,
    BetaComputerScreenshotInput,
)
```